A choir-management app has a Claude helper, and its developer has been rating it on a home-made scale from "locked down" to "wide open." The scale doesn't tell her how Anthropic would view the helper if she served choirs with Enterprise Frontier Safeguards (EFS), or with zero data retention (ZDR) on certain models.

Claude Platform uses two categories instead of a scale. An offering is promptable only when two things are both true of end customers (here, the choirs): they can tell Claude what to do in their own words, and they can get back whatever they ask for. If the product reliably limits either side, or both, the offering is non-promptable. A limit counts only when the product enforces it.

A helper where directors type anything and read Claude's reply is promptable. A button that turns pasted rehearsal notes into a summary, using only her instructions, is non-promptable.